The wait for response headers on the first attempt of a streaming request in Claude Code can be set anywhere from 10 seconds to 30 minutes, with values outside that range clamped to it, and each 32KB of request body earns one extra second. The control is the environment variable `CLAUDE_STREAM_FIRST_BYTE_TIMEOUT_MS`, given a value of at least 1. Sessions behind a Claude apps gateway have this deadline off until the variable is `1` or higher, and versions earlier than v2.1.307 disregarded the variable in those sessions.